On-call engineer Rafael gets paged because a job that inventories uploaded files on the Claude API failed. The alert says only "400", and the job's handler logs every such failure as a malformed request, which leaves him nothing to go on.

He should log the response body. Besides the general HTTP errors that any method can return, List Files (`GET /v1/files`) in the beta Files API can return four specific errors, all with HTTP status 400:

- `claude_code_key_creator_not_member`
- `cmek_key_disabled`
- `cmek_key_network_blocked`
- `organization_on_hold`

Each code appears as the value of `error.details.error_code` in the response body. Because the four share one status, the status alone cannot tell them apart. Rafael's handler should read `error.details.error_code`, put it in the alert, and keep a fallback branch for the general HTTP errors.